An on-call engineer at a meal-kit company wants a quick terminal command that prints who is working on this week's menu plan and what state each participant is in. So far she has been reconstructing that by replaying the event log.

Claude Managed Agents (beta, header `managed-agents-2026-04-01`) can list a session's threads directly. A session thread is where one agent of a multiagent session works, and each listed thread exposes `thread.status` and `thread.agent`. With the Python SDK:

```python
for thread in client.beta.sessions.threads.list(session.id):
    agent = thread.agent
    label = agent.type if agent.type == "advisor" else agent.name
    print(f"[{label}] {thread.status}")
```

The label line handles two cases: when the agent's `type` is `"advisor"`, the type serves as the label, and otherwise the agent's `name` does. The full list includes the primary thread as well.